The lesson reflection in "Putting It All Together", part of Claude Academy's AI Fluency for Creative Work course, opens by asking about the personal AI use policy that the learner has just assembled. Its first question reads: "Which single decision in your policy would have been different, or absent, without the analysis behind it?" The learner is asked to pick out one decision only.